**I freelance and run a separate Claude-powered project for each client. Is there a per-project container in the Console, or do I just name my keys carefully?**

The container is called a Workspace. Anthropic added Workspaces to the Developer Console on September 10, 2024, and two of the abilities they brought match your situation: grouping API keys and tracking usage by project. With one Workspace per client project, that project's keys are grouped together and you can follow its usage on its own, without depending on a key-naming convention. The same September 2024 release also let Workspaces carry custom spend or rate limits and control access with user roles.